# Citation Provenance in Claude for Law School Clinics

Claude for Law School Clinics is the `legal-clinic` plugin in Anthropic's claude-for-legal GitHub repository. It serves clinics where law students, supervised by clinical professors, give free legal help. The plugin labels each citation according to where it came from, and its README describes these labels as tiers meant to send verification time where it matters.

## The research connectors

A connector links the plugin to an outside service, and two of them handle legal research. **CourtListener** supplies Free Law Project's U.S. court opinions and PACER dockets. **Descrybe** offers primary-law search, citation lookup and quoted-language verification.

## The tiers

When a citation is retrieved through CourtListener or Descrybe, the plugin tags it with its source, so a reader can trace it back. When a citation comes from the model's own knowledge or from web search, it carries the tag `[verify]` or `[verify-pinpoint]`, and someone should check it against a primary source before anyone relies on it.

## Why the order of setup matters

The README advises users to connect a research tool first, because the citation guardrails depend on it. The plugin still runs with no research tool connected, but two things change. Every citation receives the `[verify]` tag, and the reviewer note placed above each deliverable records that sources weren't verified. In the README's words, "The plugin works either way; it just does more of the verification for you when a research tool is connected."

Whichever tier a citation falls in, every output of the plugin remains a draft for student analysis and attorney review.